Progress updates in a Claude API response are counted in `usage.output_tokens`, the billed output total, at their full length. They are not included in `usage.output_tokens_details.thinking_tokens`, the field that reports the portion of output spent on Claude's thinking. A response with progress updates is billed for them as output, while its thinking figure stays free of them.